**`https://auth.claude.com/oauth/authorize`**

This URL is where your back end redirects the customer's browser in Linked billing (Claude Platform OAuth, beta), after the pushed authorization request has passed the approval's details to `auth.claude.com`. It takes two query parameters: your `client_id` and the `request_uri` that request returned. Because a `request_uri` works once and expires after 10 minutes, each click needs its own pushed authorization request. In Python:

```python
from urllib.parse import urlencode

query = {"client_id": CLIENT_ID, "request_uri": response.json()["request_uri"]}
approval_url = f"https://auth.claude.com/oauth/authorize?{urlencode(query)}"
```